SEP-1730, the Model Context Protocol (MCP) SDK tiering proposal created on 2025-10-29, sets different documentation bars for its two upper tiers. A Tier 1 ("fully supported") SDK needs comprehensive documentation with examples for all features. A Tier 2 ("commitment to be fully supported") SDK needs only basic documentation covering core features. Both tiers must publish a dependency update policy. The proposal is Final and describes the design as it was accepted.